**One rule for deciding what runs in the background**

*I'm writing a dispatcher for a Messages API agent with a mix of tools. What test decides if a call can get a "still working" reply now and its outcome later?*

Start by asking whether the tool is a custom tool that the request defines. Only such calls can be answered with a running result (a `tool_result` with `status: "running"`) and become async calls, on Claude Opus 4.8 and newer models. That rules out:

- server tools
- tools of the MCP connector
- the wait tool itself
- Anthropic-schema client tools, such as bash, text editor, memory and computer use

A custom tool's call is still excluded if Claude's code made it (programmatic tool calling), if the request no longer defines the tool, or if its result has `tool_reference` blocks.